Five S3 permissions let Zoom store Video SDK recordings in a customer's bucket through an IAM role. On the bucket resource, `arn:aws:s3:::your_bucket_name`, the role is allowed `s3:ListBucket` and `s3:GetBucketLocation`. On the objects, matched by `arn:aws:s3:::your_bucket_name/*`, it is allowed `s3:GetObject`, `s3:PutObject` and `s3:DeleteObject`. Together they make up the IAM policy that the Zoom plugin for Claude specifies for Cross Account Access, the role-based authentication method of Zoom BYOS (Bring Your Own Storage).